**Redeemed, and still charged for writing to the cache**

A cache write charge on a retry after a Claude refusal doesn't have to mean that redemption failed. Only what the refusing model had read from its cache gets credited, so anything beyond that can still be billed as a write on the fallback model. This is the expected meaning of the value `redeemed` in `usage.fallback_credit.status`, the status reported by the fallback credit beta (`fallback-credit-2026-07-01`).